**Q: I'm writing the token verifier for our Claude Tag gateway. Which signing algorithms should it accept, and should it fail on claims it doesn't know?**

Accept ES256. Identity tokens from Claude Tag's federated agent access, which Claude sends to your gateway, are signed with ES256 only, so the verifier has no other algorithm to support.

Don't fail on unknown claims. A claim is a named field in the token, such as `sub` or `jti`, and verifiers must ignore any claims they don't recognize. If your validation rejects tokens that carry unexpected fields, relax that check so it passes over them. Tokens last 10 minutes.